`healthy`, the Admin API field reporting whether an Amazon S3 customer-owned storage bucket passed its latest check, can remain `true` after the bucket stops working. In Enterprise Frontier Safeguards (beta), a daily check that reaches no result leaves both `healthy` and `last_checked_at`, the time of the latest check, as they were. Don't rely on the two fields alone. To notice a failure, watch for new objects under `slab/` or `safeguards-data/slab/` while you send requests.